**When two CRMs are connected to the Small Business plugin**

A business owner may have two CRMs connected, such as HubSpot and Salesforce. Anthropic's Small Business plugin leaves that choice to the owner, who picks one in the multiple-choice at Step 5 of the plugin's router. The skill states its choice of system and takes the lead pool and pipeline totals from that system alone. All four of Salesforce, Zoho CRM, Monday.com and HubSpot count as peers, so a single connected one is simply the one used. The plugin's `crm-of-record.md` calls the system being read the CRM of record.